`Plugin name "<name>" reads as one of Anthropic's own` is a warning, not an error, from the Claude Code command `claude plugin validate`. It appears when `claude`, `anthropic`, or `anthropics` occurs as a whole word in the plugin name, in a position that the stricter reserved-name error doesn't cover. The name `mcp-for-claude` is an example. The error applies instead to cases such as a name that starts with `claude-`, a name that is exactly `anthropic`, or a name with `official` beside `claude`.